**Per-engagement and per-queue recording operations in the Zoom Contact Center API**

`listEngagementRecordings` and `deleteEngagementRecordings` list and delete the recordings of one engagement, chosen by `{engagementId}`. `listQueueRecordings` and `deleteQueueRecordings` do the same for one queue, chosen by `{queueId}`. In each pair, listing uses GET and deleting uses DELETE on a shared path.

```
GET    /contact_center/engagements/{engagementId}/recordings  listEngagementRecordings
DELETE /contact_center/engagements/{engagementId}/recordings  deleteEngagementRecordings
GET    /contact_center/queues/{queueId}/recordings            listQueueRecordings
DELETE /contact_center/queues/{queueId}/recordings            deleteQueueRecordings
```